# Configuration review: extensions in a Claude Desktop migration

An admin plans to import this excerpt into the Enterprise Admin Console, with automatic import on so that Claude Desktop 5.11492.0 or later copies users' earlier work into the organization:

```json
{
  "userPluginUploadsEnabled": false,
  "skillCreationEnabled": false
}
```

**Both keys block part of the migration.** Plugins that users uploaded migrate unless `userPluginUploadsEnabled` is `false`, and skills that users saved migrate unless `skillCreationEnabled` is `false`. As written, both are skipped, and changing the settings later doesn't migrate skipped items.

**Optional organization plugins need a matching offer.** Those that users turned on come across only if you offer them from your plugins directory, from a marketplace that your inference gateway serves, or from a marketplace at the same repository or URL as before. Users set up skipped ones again, along with marketplaces they added themselves and the plugins from them.

**Keep connector names stable.** With Claude Desktop 20.12914.0 or later, users' choices to turn off tools and connectors, or to have Claude ask before using a tool, carry over, but not to a connector named differently in your organization. Some earlier versions turn these tools back on.

**Expect new sign-ins.** Any connector that asks users to click **Connect** needs it again. With sign-in through your identity provider (OIDC), that means every connector they had signed in to. A server that accepts a token in a header can use a **Headers helper script** instead.

**Tell users what no setting preserves:** other per-tool permissions, "Always allow" choices in Claude tab tasks and scheduled tasks, model and notification preferences, sidebar pins of sessions and scheduled tasks, links on project pages, access to a project's folder in Chat, and design systems added on the computer.